**Worked Example: One Founder's Task List, Read Through the Founder's Playbook**

Consider a hypothetical founder in 2026 who has a product idea and no place in a Y Combinator (YC) cohort. Anthropic's guide "The Founder's Playbook: Building an AI-Native Startup" names five kinds of work that AI can do in 2026, and each one matches an item on this founder's list.

1. The founder needs to understand the market. The playbook says AI can conduct market research.
2. Competitors have to be sized up. AI can synthesize competitive landscapes, according to the guide.
3. The product has to be built, and writing production code is on the playbook's list.
4. Investors will want something to read, and the guide says AI can draft investor materials.
5. Day-to-day operations need handling, and the playbook says AI can automate operational workflows.

A further obstacle is integration, meaning the joining of the tools, platforms and systems needed to bring the idea to life. The playbook says the learning curves here were once steep even for experienced technical founders. It argues that AI has eradicated them and has thereby, above all else, leveled the playing field around who can launch a startup or build a product.

The missing YC cohort does not rule this founder out either. The guide states that joining one is not needed for success, and it describes founders in 2026 as treating AI as core technical and organizational infrastructure.